In a genealogy app, most requests are easy lookups, but a few family trees with conflicting records defeat the cheaper Claude model and eat much of the budget. The developer's workaround was to send every request to Claude Fable 5.2, the frontier model, which means paying frontier rates for the easy lookups too.

Multimodel strategies on Claude Platform exist for this pattern. A small number of hard tasks, the tail of the workload, tends to dominate spend. A multimodel architecture spends frontier intelligence on that tail and keeps the remaining tasks off frontier rates. Anthropic measured a second model in two shapes, an advisor and an orchestrator. These are tradeoff levers, and narrower ones than prompt caching, which was usually the largest lever in Anthropic's measurements. The developer should compare the setups on cost per completed task using the app's own requests.